The ignore-unknowns rule of Inference hooks (Claude Enterprise only) tells an AI security server to read the frame fields it knows and skip all others. An unrecognized block type or field is never grounds for rejecting a request. Servers that follow this rule keep working as Anthropic extends the protocol. The rule has a boundary: the arguments of a tool, found in `input`, are not protocol fields. Their names may be unfamiliar to your scanner, but they still belong in the scan.